A 25% reduction in negative merchant sentiment, 8% growth in inbound merchant conversations, and a 5.7 percentage point (5.7pp) increase in merchant issue resolution rate: Anthropic reports these three figures as the key results for one customer. That customer is Grab, the Southeast Asian super-app, and the numbers in Anthropic's case study come from its Claude-powered Merchant AI Assistant, a tool that gives business advice to merchant partners.